The owner of a small machine shop has a machine down and no sensors on it. He assumes an AI diagnosis is pointless without vibration readings or similar data.

The breakdown-diagnosis skill in Anthropic's Claude for Manufacturing plugin expects this case. It calls missing sensor data very common, says most assets are not instrumented, and states: "This is the normal run, not a degraded one." Claude is told to proceed on the maintenance history, the technicians' close-out notes, photos and the manufacturer's manual, and to say clearly that sensor evidence was unavailable.

A related case arises when readings exist but miss the moment that matters. If the sensor export does not cover the failure window, the period before the machine failed, the skill tells Claude to say so. It must not reason from adjacent data as if that data were the event.